**Q: My Zoom app already has `contact_center_variable:read:admin`, so I figure variable logs are included. Yes?**

No. Variable logs in Zoom Contact Center have their own classic OAuth scopes, separate from the scopes for variables. The APIs listed for `contact_center_variable:read:admin` get and list variables and variable groups, and no log API is among them.

Reading logs falls under `contact_center_variable_log:read:admin` ("View variable log information"), which covers List variable logs and Get a variable log. The matching write scope, `contact_center_variable_log:write:admin` ("Manage variable log information"), has a single associated API: Delete a variable log. The Zoom plugin for Claude lists these scopes in `classic-scopes.md`, a reference in its OAuth skill.